To avoid provisioning more storage, a construction-estimating startup points its second workspace at the bucket that its first workspace has been writing to for weeks. The developer sends a trial call, refreshes the listing, sees a new file, and is ready to declare success.

That file proves nothing about the second workspace. When setting up Enterprise Frontier Safeguards (EFS), in beta on Claude Models on Google Cloud (Anthropic managed), an organization may use a bucket it already has. But if another workspace already sends data there, new objects under `safeguards-data/slab/` don't show that the new workspace's bucket selection took effect.

Here the usual check of watching for arrivals is replaced by a conversation: ask the Anthropic account team before sending real traffic. Meanwhile, the new workspace gets only test requests with no sensitive data, and production stays on the existing workspaces.